While reviewing a pull request, Farah notices that her team's lookup of an organization-wide notification endpoint sets no beta flag. She wonders whether one is missing, and how to add another flag for this lookup if the team needs it.

With the Anthropic Terraform provider (public beta), the `anthropic_beta_organization_webhook` data source always sends `webhooks-2026-10-07` in the `anthropic-beta` header, so nobody has to list that value. For extra values there is an optional argument, `betas`, a List of String. Its entries are sent in addition to `webhooks-2026-10-07` and to the provider's own `betas`.

```hcl
variable "endpoint_id" {
  type = string
}

variable "extra_betas" {
  type = list(string)
}

data "anthropic_beta_organization_webhook" "org" {
  webhook_endpoint_id = var.endpoint_id
  betas               = var.extra_betas
}
```